Before approving an unattended agent that reads the company's error tracker, a security reviewer named Tomás asks where its login is kept and whether code running inside the agent could read it. For the Sentry triage quickstart in `anthropics/claude-quickstarts`, a scheduled Claude Managed Agents deployment, the answer is a vault. Sentry authentication is a refreshable `mcp_oauth` vault credential keyed to `https://mcp.sentry.dev/mcp`, the address of Sentry's hosted MCP server. Anthropic attaches the credential to the agent's connection to that server and refreshes it with the stored refresh token, which suits scheduled runs with nobody at the keyboard. The sandbox in which the agent works never holds a token, and the model never sees one. Tomás can trace the credential to the vault and the connection to `mcp.sentry.dev`.